Some part of a reconciliation agent has to open outsider-written statements, and that part is given as little reach as the design allows: two tools, `Read` and `Grep`, and no connectors at all. In Anthropic's GL Reconciler managed-agent template (anthropics/financial-services), the security table marks the orchestrator and the `resolver` as not touching untrusted documents. The one tier marked "Yes" is the `reader`.